The `lob` flag selects the line of business in the fraud-detection skill of Anthropic's Claude for Healthcare plugin. The skill supports both Medicaid and Medicare, and this single flag routes the right NCCI (National Correct Coding Initiative) tables, state exclusion lists and state policy text for whichever line of business is being screened.